**We run Claude Code cloud sessions in a self-hosted environment. Since it's our own infrastructure, we can use Bypass permissions there, correct?**

No, self-hosting doesn't change this. Bypass permissions, the mode that skips most permission prompts, is unavailable in Claude Code cloud sessions, and that includes sessions in a self-hosted environment.

Cloud sessions support three permission modes:

- **Accept edits**: in most cloud sessions, Claude can run most shell commands and make most file edits without asking.
- **Plan**: Claude explores, then proposes a plan before starting the work.
- **Auto**: routine prompts are dropped, and a background classifier checks that actions such as most shell commands and network requests align with your request.